# Timeline of a Zoom Scribe batch job

This timeline follows the `scribe` skill, part of the partner-built Zoom plugin for Claude in Anthropic's knowledge-work-plugins GitHub repository. The skill is background reference material for Zoom AI Services Scribe and is marked `user-invocable: false`. It is intended for use once a request has been routed to a transcription workflow dealing with uploaded or stored media, Build-platform JWT auth, fast mode transcription, batch jobs or transcript pipeline design. The example is a team with an archive of stored recordings.

**Before any call.** The team gets Build-platform credentials and generates an HS256 JWT (JSON Web Token).

**Mode choice.** The workflow next calls for choosing between fast mode and batch mode. An archive points to batch mode.

**Submission.** An asynchronous job is created with:

```
POST /aiservices/scribe/jobs
```

**While the job runs.** The team can receive webhook notifications or poll for status. A job's summary or state is available from:

```
GET /aiservices/scribe/jobs/{jobId}
```

A list of jobs comes from:

```
GET /aiservices/scribe/jobs
```

**If plans change.** A job that is queued or processing can be cancelled:

```
DELETE /aiservices/scribe/jobs/{jobId}
```

**Checking individual recordings.** Per-file results are inspected with:

```
GET /aiservices/scribe/jobs/{jobId}/files
```

**Afterwards.** The workflow ends with persisting the transcript JSON and post-processing it. The path `/aiservices/scribe/jobs` serves both submission (`POST`) and listing (`GET`), and `/aiservices/scribe/jobs/{jobId}` serves both inspection (`GET`) and cancellation (`DELETE`), so on those two paths the HTTP method determines the action.